**Sticky-served turn**

A sticky-served turn is a turn that the Claude Messages API routes directly to the fallback model because an earlier turn in the same conversation fell back. The term belongs to server-side fallback, the beta feature on the Claude API and Claude Platform on AWS that retries classifier-blocked Claude Fable 5 requests on Claude Opus 4.8. Such a turn has no `{"type": "fallback"}` content block: the request went straight to Opus 4.8, so `content` contains no boundary to mark. Code that looks only for fallback blocks will miss it, whereas `usage.iterations` reveals it.